Years ago, a theater equipment rental company put a connection pooler in front of its database. The engineer who configured it has left. The current team is scheduling the move of its quoting agents to self-hosted Claude Managed Agents 0.20.0 and assumes that the pooler has nothing to do with it.

They need to find out two things first: whether the pooler is PgBouncer, and whether it runs in transaction mode. If both are true, the way the servers connect to the database has to change before the upgrade. Otherwise, sessions can end permanently, which here could mean losing a customer's quote conversation halfway through.

The requirement isn't limited to a pooler that a team runs itself. Azure's built-in PgBouncer counts as well when it's in transaction mode.